**Why can't I get at my cloud sessions from Claude Code in VS Code?**

*I have `CLAUDE_CODE_DISABLE_NONESSENTIAL_TRAFFIC` set, and VS Code is complaining about it. Is there another way in?*

Yes, open your cloud sessions at claude.ai/code. The message you're seeing in VS Code is:

```
Cloud sessions are unavailable while CLAUDE_CODE_DISABLE_NONESSENTIAL_TRAFFIC is set
```

Claude Code shows it because that variable is set, and while it is, cloud sessions aren't available to you inside VS Code. The recommended response is to go to https://claude.ai/code and open the cloud sessions from there instead.